**Q: So say my project is up and running in AQUA. Some days I need a tiny tweak, and other days it's a big new capability. Do both get the same heavy process?**

They get different treatment, because `aqua-feature` sizes the work first. In the Aqua plugin, listed in the Claude plugin marketplace, `aqua-feature` is stage 6 of AQUA (AI-powered Quality & Unified Application Engineering), and it builds a feature or a change in an AQUA project. A small change takes a lean path under Ponytail, one of the things that AQUA's feature loop is built on, alongside GitHub Spec Kit and security skills. A large feature takes a fuller path, which includes research and at least 3 questions.